**Reference: what each client event does to open calls and scripts**

Claude Managed Agents offers async tools in beta under the header `managed-agents-2026-04-01`. While the agent's scripts and their tool calls are open, a client can message the agent, request a report, end work early, or reconnect. The events used for these tasks differ in how much they change.

| Event | Effect on calls | Effect on scripts |
|---|---|---|
| `user.message` | Allows none, denies none; closes none except after some stops | Ends none, except after some stops |
| `user.custom_tool_result` with `is_error` set to `true` | Ends the one custom tool call | The calling script gets the error; the others continue |
| `user.interrupt` | Closes the open calls of the scripts it ends | Ends every open script of the threads it reaches |

Three notes complete the table.

The error result is the second of two steps. Stop the work in your own code first, and then say in the result's text that you stopped the call and whether you know how it turned out. The flag is spelled `isError` in the Java and PHP SDKs and `IsError` in C# and Go. A call that still awaits your confirmation takes a denial, not a result.

An interrupt acts per thread and doesn't pick out a single script. Before sending one, work out which threads it reaches, because all of their open scripts end.

A fourth event, `system.message`, has a timing property to plan for. If you send it along with a call's result, it can take effect before the agent reads the output of the script. Write it so that it makes sense to an agent that hasn't yet seen that output.